"Retired" in the Claude API's tool use pricing table marks a model that may still be available on other cloud platforms. The table keeps token counts for such models and names their exceptions. Claude Sonnet 4.5 is retired, except on Amazon Bedrock (bedrock-runtime). Claude Opus 4 and Claude Sonnet 4 are retired, except on Claude Models on Google Cloud (Google managed). Claude Opus 4.1 is retired, except on Claude Models on Google Cloud (Google managed) and Bedrock.